The Copilot Money connector, which links the Copilot Money personal finance app to Claude, handles sign-in with OAuth. Copilot Money describes OAuth as the same secure login standard used by its data aggregators, and says that as a result a user's Copilot credentials are never shared with the AI tool. The company also recommends a step before connecting: reviewing the AI tool's privacy policy to understand how the user's data may be used.